Suppose a skill enabled on your claude.ai account needs to execute a command from its body, and you plan to use it in a Claude Code cloud session. That is permitted: cloud sessions load the skills enabled for your account and let their commands execute, with the ordinary permission checks governing them. The skill feature involved is the `!` command, and being synced from claude.ai doesn't block it in a cloud session.